**I set up connectors on claude.ai last week. Do I have to add each one again in the Claude Code CLI with `claude mcp add`?**

No. Connectors you add at claude.ai/customize/connectors load automatically in the Claude Code CLI. The condition is that you sign in to the CLI with the same claude.ai account that holds those connectors.

This is one of several ways to get MCP (Model Context Protocol) servers, which supply tools beyond Claude Code's built-in set, into your terminal sessions. The `claude mcp add` command and a project's `.mcp.json` file are other routes, for servers you want to register directly in Claude Code.